`inferenceIdpOidc` (since version 2.7032.0) makes Claude Desktop on third-party (3P) send the user's identity-provider token as the Bearer credential, and on Amazon Bedrock it needs two more settings. Amazon Bedrock itself does not accept that token, so set `inferenceBedrockBaseUrl` to a proxy that checks it. Also list your models in `inferenceModels`. The proxy must check the token's audience (`aud`), or it accepts any token from your tenant.